Must three tool requests that arrive in the same Claude API response be started at the same moment? No. An application may hand all three to `asyncio.gather` or `Promise.all`, take them in order of appearance, or run two together and the third afterward. The API leaves scheduling of `tool_use` blocks open, which is how execution works in parallel tool use. That freedom stops at the browser use tool and the computer use tool, whose batched calls require sequential execution.